**Q: I merged a half-finished policy into `claude-config` with `mode: observe`, assuming it was harmless, and now the Claude Approvals check fails in other repos. Why?**

The file is probably invalid. Organization policies in Claude Approvals are on by default, so the `.claude/approvals.yml` on the default branch of `claude-config`, the config repository for organization-wide rules, is in use once you merge it. If that file is invalid, the **Claude Approvals** check fails in your other repositories too.

Observe mode doesn't shield you from this. The `mode: observe` line makes the check show what the rules would decide instead of enforcing them, but an invalid organization policy fails the check even in that mode. Correct the file and merge the fix into the default branch of `claude-config`.